**Why retrying a blocked project delete does not help**

Repeating a refused delete of a project in the new projects experience makes no progress while the blocker remains, because the Claude Compliance API keeps giving the same answer. The refused attempt removes nothing at all, although any sessions that a previous request for that project deleted are still gone. This describes the 409 Conflict from `DELETE /v1/compliance/apps/projects/{project_id}` whose message says the project has "sessions attached to it that this API cannot delete". Remove the cause first, then resend.